**Exercises with answers: models and cache writes in Resumable Messages**

These problems concern Resumable Messages, the beta feature (header `resumption-2026-10-08`) that continues a paused turn with resuming requests.

**1.** A team wants an Opus or Sonnet model. Which IDs can it choose from?

*Answer.* Opus: `claude-opus-5-6`, `claude-opus-5-5`, `claude-opus-5` and `claude-opus-4-8`. Sonnet: `claude-sonnet-5-6`, `claude-sonnet-5-5` and `claude-sonnet-5`. The remaining supported models are `claude-fable-5-2`, `claude-fable-5-1`, `claude-fable-5`, `claude-mythos-5-2`, `claude-mythos-5-1`, `claude-mythos-5` and `claude-haiku-5-5`.

**2.** A Go service on Claude Models on Google Cloud (Google managed) uses prompt caching and lowers `MaxTokens` on each resuming request. What billing effect can follow?

*Answer.* Another cache write. On that platform, changing `max_tokens` can cause one, and so can the order of the JSON fields in the request. The setting is `MaxTokens` in Go and C#, `maxTokens` in PHP and `.maxTokens()` in Java.

**3.** On the Claude API, a turn with prompt caching is resumed many times, and the cache has not expired. A late request still shows a new cache write. Give a possible cause.

*Answer.* The prompt grew. Earlier output is part of what each resuming request carries, and it can leave the last cache write outside the lookback window of prompt caching. Another write results.

**4.** Name a second pricing effect of that growth.

*Answer.* On some models, the earlier output can trigger long context pricing. This does not apply to every model, so check the pricing of the one in use.